So that callers of Anthropic's Rust SDK can implement its traits with plain `async fn`, the methods of those traits are declared to return `impl Future + Send`. Their inputs arrive bundled in a single request or context value, and that value can gain fields over time. Where no caller is meant to supply an implementation, because only the crate provides one, the trait is sealed. Both requirements come from the `CLAUDE.md` file in the anthropic-sdk-rust repository.